**Q: How does a hedged request to the Claude API differ from a plain retry, and when is it off limits?**

A hedge doesn't wait for the first attempt to end. You pick a deadline, and if the task is still running when the deadline arrives, you start a second attempt alongside it and keep whichever of the two finishes first. Because both attempts may do their work, hedge only operations that are safe to run twice. Summarizing a document qualifies. An agent task that sends an email or places an order through a tool doesn't, since the action could happen twice. Each task that reaches the deadline also pays for a second attempt, less if you cancel the slower one.